**Does `agent: null` put me back on the agent I launched with?**

It doesn't. In the TypeScript Agent SDK, passing `agent: null` to the `Query` method `applyFlagSettings()` (streaming input mode only) runs the main thread with no agent, starting with the next turn. It restores neither the `agent` option of `query()` nor an `agent` from a settings file.

```typescript
const q = query({ prompt: messageStream });
await q.applyFlagSettings({ agent: null });
```

The model can change as a result. If the cleared agent had applied its own model, the session returns to the model it resolved at startup. Most keys fall back to earlier values when cleared with `null`, but `agent` resets session state, as `model`, `effortLevel` and `ultracode` do.